Browser use and computer use are the two Claude tools behind the beta toolsets in Anthropic's Python and TypeScript SDKs. They give a supported model, such as `claude-sonnet-5-6`, different ways to act. The first works on webpages: Claude navigates them, reads them, and interacts with them. The second works on a desktop: Claude is sent screenshots of it and operates the mouse and keyboard.